**Q: We have a dozen organizations under our Claude for Government tenant, and I'm nervous about changing a tenant-level setting blind. Is there some kind of dry run?**

Yes, it's called **Preview impact**, and it is on the tenant Config page. Change the setting, then select **Preview impact** before you save. You'll see, for each organization, the value it has now and the value it would get after your change. One exception applies: preview isn't offered for settings whose values are hidden for security reasons, for example settings that can contain authorization tokens. For those, you can't see the per-organization before-and-after ahead of saving.